# Comparing Datadog request bodies: envelope or flat

Datadog POST bodies come in different shapes. Some use a JSON:API envelope, which nests fields as `{"data": {"type": "...", "attributes": {...}}}`, and others are flat. The shapes below come from the endpoint reference of the datadog-api skill in Anthropic's claude-tag-plugins repository.

| Endpoint | Shape | `type` value |
|---|---|---|
| `POST /api/v2/events/search` | flat | none |
| `POST /api/v2/spans/events/search` | envelope | `search_request` |
| `POST /api/v2/downtime` | envelope | `downtime` |
| `POST /api/v2/incidents` | envelope | `incidents` |
| `POST /api/v1/notebooks` | envelope | `notebooks` |

The two searches carry the same keys at different depths. Event search is flat, while span search wraps them:

```
{"filter":{"query","from","to"},"sort":"-timestamp","page":{"limit","cursor"}}
{"data":{"type":"search_request","attributes":{"filter":{"query","from","to"},"sort","page":{"limit","cursor"}}}}
```

Span aggregation at `POST /api/v2/spans/analytics/aggregate` reuses that envelope and adds `attributes.compute` and `attributes.group_by`, which behave like log aggregation. For events, a body can be avoided: `GET /api/v2/events` performs the same search with `filter[query]`-style params, and `GET /api/v1/events` queries the stream with `start` and `end` in Unix seconds.

The three creation bodies look like this:

```
{"data":{"type":"downtime","attributes":{"scope":"env:prod","schedule":{"start":"...","end":"..."},"monitor_identifier":{"monitor_tags":["*"]}}}}
{"data":{"type":"incidents","attributes":{"title","customer_impacted":false,"fields":{"severity":{"type":"dropdown","value":"SEV-3"}}}}}
{"data":{"type":"notebooks","attributes":{"name","cells":[...],"time":{"live_span":"1h"}}}}
```

Each has its own conditions. A downtime must include `scope` and `monitor_identifier`, the latter being `{"monitor_id":<id>}` or `{"monitor_tags":[...]}`, and its schedule uses ISO-8601 timestamps with a zero UTC offset. The incident body belongs to endpoints that the reference calls unstable/beta, whose shapes may shift. The notebook body is enveloped although its path is v1.